A radio station's playlist builder was moved to a different Claude model, and its developer assumed that the reasoning behavior would come along unchanged. On the Claude API, the `thinking` field configures thinking, and each model has its own behavior for each value. How thinking is displayed also has defaults. A setting tested on `claude-opus-4-6` therefore deserves a fresh check on `claude-opus-5-6`.

The playlist builder uses tools, where the thinking type decides when reasoning appears. Adaptive thinking reasons when the request or tool result calls for it. Extended thinking, which is deprecated, always reasons before the first call, and after a tool result only with a beta. `"between_tools"` produces no reasoning but returns progress updates with text. `"disabled"` produces none.

A turn runs with one setting, so the developer changes `thinking` only after Claude's full response. Looking for `thinking` blocks in the response confirms whether Claude thought.